**Confirming which hook blocked an action in a Claude Desktop SSH session**

Seeing an action blocked doesn't show whether the plugin's hook or the copy in the remote machine's Claude Code managed settings did it. To find out, open a fresh SSH session in Claude Desktop under a login the hook covers and attempt something harmless that it should stop. Beforehand, insert a test word into the copied script's block message, and look for it in the result. Delete the word after a pass. A failed test calls for another look at the replaced plugin variables, the installed programs and the folder permissions.